**`--certificate-oidc-issuer` in MCP tunnel verification**

`--certificate-oidc-issuer` is one of two options passed to both cosign checks on a Claude Enterprise MCP tunnel release, and its value is `https://token.actions.githubusercontent.com`. The other option, `--certificate-identity-regexp`, carries the pattern for the signing identity:

```bash
--certificate-identity-regexp '^https://github\.com/anthropics/(mcp-gateway|tunnel)/\.github/workflows/publish\.yml@refs/heads/main$' \
--certificate-oidc-issuer https://token.actions.githubusercontent.com
```

Both options go to `cosign verify` and to `cosign verify-attestation`. Should the signing identity change, the replacement pattern is published on the MCP tunnel releases page.